`allowed_hosts` is an array of host names that a Claude Managed Agents cloud environment allows when its networking type is `limited`. The array belongs inside `config.networking`, next to `allow_package_managers` and `allow_mcp_servers`. Under the `managed-agents-2026-04-01` beta, this cURL request creates an environment called `restricted-env` that allows `api.example.com`:

```bash
curl -X POST https://api.anthropic.com/v1/environments \
  -H "Content-Type: application/json" \
  -H "x-api-key: $ANTHROPIC_API_KEY" \
  -H "anthropic-version: 2026-10-21" \
  -H "anthropic-beta: managed-agents-2026-04-01" \
  -d '{
    "name": "restricted-env",
    "config": {
      "type": "cloud",
      "networking": {
        "type": "limited",
        "allow_package_managers": true,
        "allow_mcp_servers": true,
        "allowed_hosts": ["api.example.com"]
      }
    }
  }'
```